**`max_tokens` above about 21k in the Anthropic Python SDK**

`max_tokens` values higher than roughly 21k make streaming mandatory in the Anthropic Python SDK. A value of 20000 stays under that line, so this call to `claude-opus-5-6` runs without streaming and then checks whether the context window ended the output first:

```python
client = anthropic.Anthropic()

response = client.beta.messages.create(
    model="claude-opus-5-6",
    max_tokens=20000,
    messages=[
        {"role": "user", "content": "Large input that uses most of context window..."}
    ],
)

if response.stop_reason == "model_context_window_exceeded":
    print("Response reached model's context window limit")
```